**Timeline: one member's month under a Claude Enterprise spend limit**

This example follows Jane, a member of a Claude Enterprise organization billed in USD, as the Spend Limits API reports her.

**The 1st, 00:00 UTC.** Her spend resets. The limit runs on a `monthly` period, the only period supported, although clients should treat the field as an open set. Her `amount` is `"50000"`: a string in cents, worth $500.00.

**The 18th.** `period_to_date_spend` reads `"31402.5"`. The fraction is legitimate. Parsed as a decimal and divided by 100, it is $314.025. One later reading shows `"0"`, which can happen when the spend reading is temporarily unavailable; the field is informational, not transactional.

**The 22nd.** Jane clicks **Request more usage** in claude.ai. That click creates a spend limit increase request in `pending` status. The API could not have created it. While it is open she cannot file a second one, because a member has at most one pending request.

**The 23rd, morning.** An admin declines, and the request reaches `denied`, a terminal status. The admin could still raise her limit directly at any point.

**The 23rd, afternoon.** Nothing is pending, so nothing blocks Jane from asking again, and she does.

**The 24th.** The admin agrees this time and calls `POST /v1/organizations/spend_limit_increase_requests/{id}/approve`. The request becomes `approved`, the other terminal status. Calling `POST /v1/organizations/spend_limits` would have written the same per-user row without transitioning the request.

**The 1st of the next month, 00:00 UTC.** A new period opens and her spend counts from the start again.